**`compactionControl`: status in v0.129.0 and on API version 2026-10-21**

`compactionControl` turned on client-side compaction (conversation summaries requested by the client) in the Claude TypeScript SDK's tool runner. It stopped working in v0.129.0, where passing it threw an `AnthropicError`. The SDK for API version `2026-10-21` removes it from the tool runner's parameters type, so TypeScript reports an unknown property. The module `@anthropic-ai/sdk/lib/tools/CompactionControl` is gone as well. Server-side compaction is the replacement.

```typescript
// No longer valid
const runner = client.beta.messages.toolRunner({
  // ...
  compactionControl: { enabled: true, contextTokenThreshold: 100_000 }
});
```